**When the Claude API refuses an API key change it cannot attribute**

If the Claude API is unable to confirm that a request originated from the caller's organization, it refuses the change to an API key and answers with HTTP status 403. The caller can safely repeat the identical request. Should the failure continue, the next step is to reach Anthropic support and hand over the response's `request_id`. In the Organization endpoints, this refusal carries the error code `api_key_requester_unconfirmed`.